**Project-scope plugins in a worktree**

Project-scope plugins that you installed from the main checkout are one of the things a worktree shares in Claude Code. A worktree is a separate working directory of the same repository, with its own files and branch. In a CLI session, those plugins load in the worktree as well, on one condition: the worktree's own `.claude/settings.json` file must enable them. The rule is the same for a worktree created with `--worktree` and for one created with `git worktree add`.